**Three investing jobs and the Cowork plugins that serve them**

Advisors who analyze portfolios, look for drift and tax exposure, and need rebalancing recommendations at scale are served in Anthropic's Cowork by the Wealth management plugin. Sourcing and diligence work, where large document sets are reviewed, standardized financial data extracted, scenarios modeled, and opportunities scored against investment criteria, is covered by the Private equity plugin. For parsing an earnings transcript, folding new guidance into a financial model, or drafting a research note, Cowork offers the Equity research plugin.